**A dashboard that only looks at agents and sessions**

*Hey all, I'm putting together a little status page for our Claude Managed Agents setup on Claude Platform on AWS. It should show agents, their versions and sessions, and never change anything. What do I put in the role?*

Four AWS IAM actions in the `aws-external-anthropic` namespace cover those reads. `ListAgents` authorizes `GET /v1/agents`, and `GetAgent` authorizes both `GET /v1/agents/{id}` and the version list at `GET /v1/agents/{id}/versions`. For sessions, `ListSessions` maps to `GET /v1/sessions` and `GetSession` maps to `GET /v1/sessions/{id}`.

If you later look for the dashboard's calls in CloudTrail, note the classification: all four actions are Data events, the category for high-volume data-plane operations, rather than Management events, which cover control-plane operations.